**Can someone give me a complete curl command for pulling a Managed Agents agent from Bedrock?**

This command calls the Get Agent (Amazon Bedrock) endpoint of the Claude API beta:

```bash
curl https://bedrock.$AWS_REGION.amazonaws.com/anthropic/v1/agents/$AGENT_ID \
    -H 'anthropic-version: 2026-10-21' \
    -H 'anthropic-beta: managed-agents-2026-04-01' \
    --aws-sigv4 "aws:amz:$AWS_REGION:bedrock" \
    --user "$AWS_ACCESS_KEY_ID:$AWS_SECRET_ACCESS_KEY" \
    -H "x-amz-security-token: $AWS_SESSION_TOKEN"
```

It reads five shell variables. `AWS_REGION` sets the region in the host and in the SigV4 signing string, and `AGENT_ID` is the unique identifier of the agent. `AWS_ACCESS_KEY_ID`, `AWS_SECRET_ACCESS_KEY` and `AWS_SESSION_TOKEN` supply the AWS credentials. Because the URL has no `version` query parameter, the command returns the most recent version of the agent.